**Q: Am I reading this correctly that Deal Desk sends chat messages and tool approvals through the same Managed Agents call, just from different routes?**

Yes. The Deal Desk `solution/` app in Anthropic's cwc-workshops repository uses the Claude Managed Agents `events.send` call in two route handlers, and the event type is what differs. In `app/api/steer/[id]/route.ts` it sends `user.message` events and `user.define_outcome` events; defining outcomes inline is one of the things the UI lets you do. In `app/api/confirm/[id]/route.ts` it sends `user.tool_confirmation` events, which is how the UI confirms gated tool calls, meaning calls held for the user's confirmation.